A property manager's team of agents compiles a maintenance digest each Friday. The developer pays for a small server whose only job is to start the session on time, and when notifications arrive he cannot tell which agent's thread caused them.

Claude Managed Agents addressed both points on June 9, 2026. Scheduled deployments let sessions run on a cron schedule, the standard way of expressing recurring times, with no scheduler for the developer to manage. The Friday trigger can move there and the server can be shut down.

On the same date, the `session.thread_*` webhook events began including a `session_thread_id` field. It identifies the multiagent thread that triggered the event. The webhook handler can read `session_thread_id` from each of these events and group notifications by thread, keeping the plumbing agent's activity apart from the elevator agent's.